Before his agency starts using Notra, the Claude Marketplace plugin for tracking AI search visibility, an operations lead asks a practical question: beyond the brand analysis, what does it offer for organizing work, timing it and connecting it to other systems? The plugin's tool list names six kinds of object for that.

- Projects: `create_project`, `delete_project`
- Schedules: `create_schedule`, `delete_schedule`
- Event triggers: `create_event_trigger`, `delete_event_trigger`
- Skills: `create_skill`, `delete_skill`
- Integrations: `create_github_integration`, `delete_integration`
- Chats: `create_chat`

Four of these groups pair a create tool with a matching delete tool. Integrations differ slightly, since the create tool names GitHub specifically while the delete tool is simply `delete_integration`. With these eleven names the operations lead can map the Notra plugin's listed tools against his agency's routines.